Deshawn has been assigned to update a script that fetches MCP tunnel details. His first draft swaps the URL and leaves everything else alone, and his reviewer asks whether the header and permissions should also be different.

They should. Moving from the deprecated Get Tunnel endpoint of the Admin API to its replacement on the Claude API changes three values:

| | Deprecated Admin API | Claude API |
|---|---|---|
| Path | `/v1/organizations/tunnels/{tunnel_id}` | `/v1/tunnels` |
| `anthropic-beta` header | `mcp-tunnels-2026-05-19` | `mcp-tunnels-2026-06-22` |
| Scope | `org:manage_tunnels` | `workspace:manage_tunnels` |

The new scope is carried by a WIF token, so Deshawn needs that credential as well as the edited header. His old combination of `mcp-tunnels-2026-05-19` and `org:manage_tunnels` continues to work against the Admin API endpoint during the migration window. After that window the old endpoint will be removed.